**Trimming our error logs: is the `req_...` value worth keeping?**

*We log status and message for failed Claude Managed Agents calls. Someone wants to drop the `request_id` as noise.*

Keep it. Error bodies from Managed Agents endpoints (beta) follow the standard Anthropic API format and include a `request_id`, a value that starts with `req_`. Anthropic uses it to trace the request end-to-end, so it belongs in any issue you report to them. It sits at the top level of the JSON body, beside `type` and `error`:

```json
{
  "type": "error",
  "error": { "type": "api_error", "message": "..." },
  "request_id": "req_011CRv1W3XQ8XpFikNYG7RnE"
}
```

Store it along with the status code, and paste it into your report when you contact Anthropic about that failed call.